**`list_calendar_events`: a second tool definition for a Claude agent**

`list_calendar_events` is an example tool that you define yourself, and it lists all events on a given date. Its definition has the three usual parts: `name`, `description` and `input_schema`, a JSON Schema object for the arguments. The one required argument is `date`, a string with format `date`. Placed in the same `tools` array as `create_calendar_event` in a Claude API request, it lets `claude-opus-5-6` check the existing schedule before creating an event.

```python
list_tool = {
    "name": "list_calendar_events",
    "description": "List all calendar events on a given date.",
    "input_schema": {
        "type": "object",
        "properties": {
            "date": {"type": "string", "format": "date"},
        },
        "required": ["date"],
    },
}
```